# Upgrade log: a desktop testing agent on Claude Sonnet 5.6

**Run 1.** The agent, which clicks through an application to test it, was switched to Claude Sonnet 5.6 with its configuration unchanged. It still sent this field:

```json
{"thinking": {"type": "disabled"}}
```

The Claude API replied with a 400: `"thinking.type.disabled" is not supported for this model`. Claude Opus 5.5 and Claude Opus 5.6 behave the same way, and `budget_tokens` fails on all three models as well. The `thinking` field was deleted. Depth on these models is governed by `output_config.effort`, which is `medium` unless set, so the team wrote the default out for visibility:

```json
{"output_config": {"effort": "medium"}}
```

**Run 2.** A new 400 appeared: `does not support tool types: computer_20251124`. Falling back to a sibling model was considered and dropped. Claude Opus 5.6 refuses that tool type too, Claude Opus 5.5 refuses it on the Claude API, and Claude Fable 5.2 and Claude Mythos 5.2 refuse it on any platform other than Amazon Bedrock.

The old definition was replaced by the toolset:

```json
{"type": "computer_toolset_20260801"}
```

Three things were removed in the same commit because the toolset does not take them: the computer use beta header, the `name` field and the display size.

**Run 3.** The request was accepted. The remaining task was in the agent loop, the code that executes Claude's tool calls and returns results. It was written for the single `computer_20251124` tool and had to be updated for the toolset's member tool calls.